`owner_user_id` is the filter on `GET /v1/organizations/plugins` that selects one member's plugins in the Claude Enterprise Plugins API. Its value is the member's ID, which starts with `user_`, and it keeps working after that member has left the organization. The endpoint raises no error when the value matches nothing in your organization. It returns an empty page, and it handles an unmatched `marketplace_id` the same way. Zero results therefore cannot confirm that the ID was correct.